**Code review: a shell step that removes an RBAC Group member**

The change under review adds one step to a script used by a Claude Enterprise organization, the only kind of organization that has the Claude API's RBAC Groups API. The step calls Remove RBAC Group Member to take a User out of an RBAC (role-based access control) Group:

```bash
curl https://api.anthropic.com/v1/organizations/rbac_groups/$RBAC_GROUP_ID/members/$USER_ID \
    -X DELETE \
    -H 'anthropic-version: 2026-10-21' \
    -H "Authorization: Bearer $ANTHROPIC_API_KEY"
```

**On the request.** The method, URL and bearer authorization are correct for this endpoint. The author asked whether `anthropic-version` has to be there. That header is an optional string for this endpoint, and keeping it at `2026-10-21` is fine.

**On the result.** The script ignores what comes back, and it should read it. A successful call returns a `DeletedRBACGroupMember` object made of three fields: `type`, `rbac_group_id` and `user_id`, the last two being strings. The `type` field names the deleted object type, and for an RBAC Group Member its value never varies: it is `"rbac_group_member_deleted"`. Comparing `type` against that exact string gives the script a simple check before it reports the user as removed.

**On the input.** Nothing in the step looks at what kind of group `RBAC_GROUP_ID` refers to. If an identity provider provisioned the group (source type `"scim"`), its membership cannot be modified through the API and this call cannot remove the user. Please keep such groups out of the list that feeds this step.